The Rivet Reference Map in the partner-built Zoom plugin for Claude ends with four GitHub repositories, listed as important links for validation of work with Zoom's Rivet JavaScript package. `zoom/rivet-javascript-sample` is the Rivet sample app, `zoom/isv-rivet-starter` is the ISV starter sample, `zoom/Rivet-Server-Sample` is the Rivet server sample, and `zoom/rivet-javascript` holds the Rivet package source.